To predict when history will be summarized, a tabletop-rules helper on Claude Haiku 5.5 adds up only the chat messages and skips the cached rulebook in its system prompt. Summaries keep arriving earlier than its estimate.

The count is too narrow. With compaction at a token threshold on the Messages API, the trigger is compared with the whole prompt. In Anthropic's October 21, 2026 test on Claude Haiku 5.5, compaction ran at the first request whose whole prompt had reached the trigger, counting the system prompt, cache reads (tokens served from the prompt cache), and cache writes (tokens newly stored in it). Three additional sessions with a 22,000-token system prompt and a 50,000-token trigger confirmed that the system prompt counts.

The estimate should include the rulebook, cached or not. A larger system prompt leaves less room for conversation before the first summary.